Marisol maintains an open-source forum package. She has started an audit for code that strangers can reach but a fresh install never uses, and she wonders where the results will turn up. The audit is stage 1, Default Attack Surface Reduction, of the attack-surface-analysis skill in Anthropic's Claude Security plugin for Claude Code. Its last step tells Claude to write three things on local disk only, in the layout that the skill's SKILL.md gives: `findings/`, `inventory.md` and `handoff.md`. The `findings/` folder keeps a reachability record for each candidate, meaning each piece of reachable but unused code, so that every claim can be checked against a code trace. `handoff.md` is written for stage 2. The stage's report is delivered differently: Claude is told to give it as its final message, so Marisol reads it at the end of the stage.